Clicking a search box and typing "pictures of cats" yields only short text acknowledgments such as `OK`, which say little about the state of the desktop. To check the result before choosing its next step, Claude (on models that support the computer use toolset `computer_toolset_20260801`, `claude-opus-5-6` among them) typically ends such a batch of actions by capturing the screen. It doesn't do so every time, though prompting can ask for it on each batch. The member tool that performs the capture is `screenshot`.